Numbers, not strings, are what Claude Code has emitted for numeric attributes on its `api_request` and `api_error` OpenTelemetry log events since version 2.1.122. That release also began logging `@`-mention resolution through a new event, `claude_code.at_mention`. Earlier, in 2.1.121, the spans for LLM requests had gained three additions: `gen_ai.response.finish_reasons`, `stop_reason` and `user_system_prompt`, the last of which is gated behind `OTEL_LOG_USER_PROMPTS`.